# Self-test: will Claude cache it?

These exercises cover prompt caching on the Claude Messages API, where `cache_control` marks a request prefix for reuse.

**1. A 600-token prompt goes to Claude Sonnet 5.5. Is it long enough?**
Yes. The minimum cacheable length is 512 tokens on Claude Sonnet 5.5 and 5.6, on Claude Opus 5, 5.5 and 5.6, on Claude Haiku 5.5, and on versions 5, 5.1 and 5.2 of both Claude Fable and Claude Mythos.

**2. A request holds tool definitions, a system block, a user's document, a tool result and an empty text block. Which one cannot be cached?**
The empty text block. Definitions in `tools` and blocks in `system` are cacheable. In `messages.content`, text, tool use and tool result blocks are cacheable in both user and assistant turns, and images and documents are cacheable in user turns.

**3. An app quotes a manual with citations. What should be cached?**
The top-level document blocks that hold the manual. Citations are sub-content blocks, nested inside other blocks, and cannot be cached directly.

**4. A refactor starts sending `output_config.effort` at the model's default value, where the field used to be absent. Is the cache lost?**
No. Stating the default explicitly is the same as omitting the field.

**5. The effort value then changes in the middle of a conversation. What is at risk?**
Cached message blocks can be invalidated, and on some models the tools and system caches too. Models with per-message effort offer a way around this: a change delivered in a `role: "system"` message within `messages` keeps the cached prefix as it was.